Once an organization's MCP directory listing has been approved and the organization publishes it, the Claude Compliance API activity feed at `GET /v1/compliance/activities` logs the publication. The record supplies the listing's display name in `mcp_directory_server_name` alongside its ID in `mcp_directory_server_id`, so a reader can recognize the listing by name. The type to look for is `mcp_directory_server_published`.